# Worked example: giving one team a new Plugin

An administrator wants to publish an internal Plugin for a support team, using the Claude API's beta Organization endpoints. The team is represented by an RBAC Group, a group of Users in the Claude Enterprise tenant.

**Finding the group.** She lists the tenant's groups, then retrieves the team's group by its ID:

```
GET /v1/organizations/rbac_groups
GET /v1/organizations/rbac_groups/{rbac_group_id}
```

**Fixing the roster.** A `GET` on `/v1/organizations/rbac_groups/{rbac_group_id}/members` shows that a new hire is missing and a former teammate is still listed. She adds the new hire with `POST` on the same path and removes the other User with `DELETE /v1/organizations/rbac_groups/{rbac_group_id}/members/{user_id}`. Had an identity provider provisioned the group (source type `"scim"`), neither change would have been possible via the API.

**Publishing.** Uploading the files to `POST /v1/organizations/plugins` creates the organization-owned Plugin along with its first version. She confirms it with `GET /v1/organizations/plugins/{plugin_id}`.

**Targeting the team.** Installation settings say which members an organization-owned Plugin is for. She sets one for the group:

```
POST /v1/organizations/plugins/{plugin_id}/installation_settings/{target}
```

The same call can set or change a setting for the whole organization instead, and `DELETE` on that path removes the Plugin's own setting. To review the result she calls `GET /v1/organizations/plugins/{plugin_id}/installation_settings`, which lists settings with the most recently created first.

**Shipping a fix.** Later she uploads corrected files to `POST /v1/organizations/plugins/{plugin_id}/versions`. Because this Plugin's served version has not been pinned, the new version becomes the one served to members. With a pinned served version, the upload would not have taken over.